`next_page` is a response field on Claude Managed Agents (beta) list endpoints that use the `page` / `next_page` cursor scheme. While more results remain, it holds the cursor for the following page, which the client sends back in the `page` query parameter. Once the results are exhausted, its value is `null`:

```json
{ "next_page": null }
```

That fragment is what the field looks like in the final page of a list.